**Stopped run, session not archived. Safe to infer the agent did it?**

Don't rely on that inference. In Claude Managed Agents (beta), a workflow run can end with this `result` on `workflow_run.status_ended`:

```json
{"type": "stopped"}
```

Two known causes are that the agent stopped the run and that the session was archived, and the event doesn't say which applied. Those two shouldn't be treated as the only causes either, so ruling out an archive doesn't prove the agent was responsible. Record the run as stopped, show wording that names no actor, and avoid a two-way branch that assumes one cause whenever the other is absent.